**AdvisorWorld Reference Data: need an API key? Can it change anything?**

No on both counts, according to the plugin's listing in the Claude marketplace. AdvisorWorld Reference Data has seven tools for working with U.S. state income, estate, and inheritance tax reference data, and the listing says that all seven are read-only, so they retrieve information without modifying it. None of them requires an account or an API key. The same listing sets a limit on how the results should be taken: the tools provide reference information, not tax or legal advice. That applies to all seven tools, whether one is looking up a state's data or comparing jurisdictions.